**Q: If someone captures a validly signed MCP webhook delivery and resends it, the signature still checks out. What stops that?**

Webhook mode in SEP-3415, the Model Context Protocol (MCP) Events Extension (created 2026-10-05, status Final), defends against replay of captured deliveries with three mechanisms:

- **A freshness window.** The `webhook-timestamp` value limits how long a delivery is acceptable: reject it after 5 minutes.
- **Deduplication.** The `webhook-id` value lets the receiver discard a delivery it has already seen.
- **A challenge nonce.** The nonce used in endpoint verification, the check that precedes activation of delivery, is single-use and short-lived.

`webhook-timestamp` and `webhook-id` come from Standard Webhooks, which the extension adopts as a profile.